**Q: For skills served over MCP, what do I have to report about each file? Is the size in characters or bytes?**

It is in bytes. In SEP-2640, the MCP Skills Extension proposal created on 2026-04-23, a skill's entry in a `skills/list` result can carry a `resources` array enumerating the skill's files. Each item has three required fields: `uri` is the file's resource URI, `digest` is the file's SHA-256 digest, and `size` is the length in bytes of the file's raw content.

```json
{
  "uri": "skill://pdf-processing/scripts/extract.py",
  "digest": "sha256:f7a8b9c0...",
  "size": 4096
}
```

The proposal's examples write the digest with a `sha256:` prefix, and the hash above is shortened for display. SEP-2640 is Final and serves as a historical record, so later protocol changes are found in the current MCP specification.